`People.Read`, `Team.ReadBasic.All` and `Channel.ReadBasic.All` are permissions that Claude for Government release 2026.09.30.1 added to the **Read access** list of the Microsoft 365 connector, under Config > Integrations. Together they let Claude search for people and list a member's teams and channels. They require Claude Desktop 1.32885.1 or later.